Claude Managed Agents on Amazon Bedrock supports vision, Claude's image input feature, for all models. The condition attached is the source type: only base64 sources are accepted. An image meant for an agent on Bedrock is therefore supplied as base64-encoded data, and the URL and Files API `file_id` source types are unavailable for it.